Lucía is on a long flight with no internet, editing a Claude Code plugin whose code reacts to events. Until now she has checked her changes by opening a session and trying things by hand.

A plugin whose code registers event handlers is called a mod, and `claude plugin test` runs a mod's tests from the shell. The command needs no Claude Code session, no sign-in, and no network, so it works from her seat.

```bash
claude plugin test [directory]
```

The `[directory]` argument is the mod's directory. For a mod in `./first-mod`, she runs:

```bash
claude plugin test ./first-mod
```

If she is already inside the mod's folder, `claude plugin test` with no argument is enough, because the directory defaults to the current one.